The geometry estimate is one of the inputs read by the hours step of `quote-build`, a skill in Anthropic's Claude for Manufacturing plugin. It follows the contract in `shared/contracts/geometry-estimate.md` and has two possible origins: step 7 of the `rfq-to-quote` skill, or entry typed by the estimator. The estimate feeds rung 3, the geometry-derived level of the skill's four-rung ladder of hour sources. When it is absent, rung 3 does not exist, and the internal sheet says that the design step did not run and why.